**Getting DAU, WAU, and MAU for Claude Enterprise**

*Leadership wants monthly active users, seat counts, and some idea of whether people touch skills and connectors. Do I need to roll all that up from per-user records myself?*

No, the Claude Enterprise Analytics API already offers organization-level views. Its activity summaries report daily, weekly, and monthly active users, together with seat counts and pending invites.

For the feature question, it has adoption breakdowns covering four areas: classic projects, the new projects experience, skills, and connectors. All of this is engagement and adoption data, which is available on all Claude Enterprise plans. You call the API with an Analytics API key that your organization's primary owner creates in claude.ai.